`networking` is an optional field of `auth` when the Claude API's beta Update a Credential endpoint (`POST /v1/vaults/{vault_id}/credentials/{credential_id}`) modifies an environment variable vault credential, meaning one whose `auth.type` is `"environment_variable"`. It carries the new networking scope as a `BetaManagedAgentsCredentialNetworkingParams` value. The scope that is sent replaces the stored scope as a whole, unlike the endpoint's `metadata` parameter, which is a patch that preserves omitted keys.